**Q: Two things on mounting a GitHub repo in Claude Managed Agents: how do I choose what gets checked out, and where does the clone land?**

Both are fields on the `github_repository` resource that you pass when creating a session (beta `managed-agents-2026-04-01`). `checkout` pins a branch or a commit. A branch looks like this as a Python SDK resource field:

```python
"checkout": {"type": "branch", "name": "main"}
```

The clone lands at `/workspace/<repo-name>` by default, so `https://github.com/anthropics/claude-cookbooks` is mounted at `/workspace/claude-cookbooks`. Set `mount_path` on the same resource to override that location. The clone happens at session start on Anthropic-hosted `anthropic_cloud` environments; self-hosted sandboxes don't clone GitHub repositories.